`BetaManagedAgentsSessionAsyncToolsEnabledParams` enables async tools on a Claude Managed Agents (beta) session in the Java SDK. You import it from `com.anthropic.models.beta.sessions`, build it with `.builder().build()` and pass it to `.asyncTools(...)` on the `SessionCreateParams` builder. The setting is therefore supplied at the moment the session is created.

```java
import com.anthropic.models.beta.sessions.BetaManagedAgentsSessionAsyncToolsEnabledParams;

SessionCreateParams.builder()
    .agent(agent.id())
    .environmentId(environment.id())
    .asyncTools(BetaManagedAgentsSessionAsyncToolsEnabledParams.builder().build())
    .build()
```